**Hi, first week on this. The MCP tunnel setup log for our Claude Enterprise org has a 400 after `registering certificate`. What can cause that?**

There are four documented causes, and the message tells you which one applies. With `maximum of 2 non-archived certificates`, make room for the new CA (certificate authority) by having an Owner revoke an unused certificate; revoking one that an install still uses makes its requests fail immediately. If the tunnel is archived, set up a new tunnel, because archiving is permanent. If a customer-managed encryption key is disabled or revoked, have the key turned on again and rerun setup. If the 400 concerns your organization's configuration, contact your Anthropic account team.